**I edited `model` in my settings file while Claude Code was running and nothing changed. I thought settings reload live?**

Most do, but Claude Code reads certain keys only once, when the session starts, and an edit to one of those never reaches the running session. `model` is one of them, along with `effortLevel` and `modelSettings`.

Use the in-session commands for these. Run `/model` to switch models and `/effort` to change effort. Note that `/model` saves your pick as the default for new sessions unless you press `s` on the model's row, and the first request after a switch re-reads the conversation uncached. Some admin-side keys, such as `requiredMinimumVersion`, wait for a restart as well.